# How to revoke a Claude API key with curl

These steps permanently turn off one API key through the Claude API's Revoke API Key endpoint, a beta organization endpoint. Read them through first, because a revocation can't be reversed.

**1. Put the target key's ID in a variable.** The endpoint has a single path parameter, `api_key_id`, a string that holds the ID of the key to revoke. An example ID looks like `apikey_01BcDeFgHjKmNpQrStUvWxYz`.

```bash
API_KEY_ID=apikey_01BcDeFgHjKmNpQrStUvWxYz
```

**2. Keep the two variables apart.** `$API_KEY_ID` goes in the URL and says which key is being turned off. `$ANTHROPIC_API_KEY` goes in the `Authorization` header as a bearer credential and authenticates the call.

**3. Send a POST with no body.** The ID in the path is all the input that the example request carries, so it declares a content length of zero:

```bash
curl https://api.anthropic.com/v1/organizations/api_keys/$API_KEY_ID/revoke \
    -X POST \
    -H 'Content-Length: 0' \
    -H 'anthropic-version: 2026-10-21' \
    -H "Authorization: Bearer $ANTHROPIC_API_KEY"
```

The `anthropic-version` header is an optional string on this endpoint. The command above includes it with the value `2026-10-21`.

**4. Look at the HTTP status before moving on.** A 200 response carries an object that describes the key. A 5xx error, meaning any server-side status in the 500 range, leaves the result uncertain: the key might still work. In that case, run the same command again and do not count the key as revoked on the strength of the failed attempt.